Once enabled in a Claude Platform workspace, Enterprise Frontier Safeguards (EFS) applies to every request to every model in that workspace. EFS is the beta Zero Data Retention offering for eligible organizations, and it is not limited to models that require data retention: models without that requirement fall under it too. A single workspace can't have EFS on for some models and off for others. To put only some traffic on EFS, set up separate workspaces and choose between them by API key or workspace ID.